**MVP stage versus Launch stage: what changes**

Several habits that serve a startup at the MVP (minimum viable product) stage become problems one stage later, according to Anthropic's "The Founder's Playbook: Building an AI-Native Startup." The table sets the two stages side by side.

| Area | MVP stage | Launch stage |
|---|---|---|
| What is being proved | The product deserves to exist. | The business deserves to grow. |
| Founder's position | The company is naturally founder-centric, as in the Idea stage, since full situational awareness and tight feedback loops are needed. | A founder who holds every thread becomes a bottleneck. |
| Technical debt | Some debt is a reasonable tradeoff for velocity. | The debt gets more expensive to fix the longer it goes unaddressed. |
| Compliance | Certain requirements did not apply to a prototype. | They apply once the startup handles customer data, processes payments or sells into regulated industries. |
| Architectural decisions | They often lived in the founder's head. | They should be written into a `CLAUDE.md` file. |

Each shift comes with a prescribed response. For the founder's role, the aim is to build operational systems that reserve attention for founder-only decisions, without the founder leaving the company. For debt, the guide calls for a systematic architectural audit, targeted refactoring of the worst weaknesses and meaningfully broader test coverage, so that new feature work does not reintroduce old problems. For security and compliance, it wants a systematic review before production scale arrives, with every finding handled as a required remediation and not as a suggestion. The `CLAUDE.md` file ensures that each later Claude Code session starts with a shared picture of the system's design and the reasons for it.